Getting an Excel workbook from the Claude API in Python takes a prompt plus three additions: a skill entry of type `anthropic` with `skill_id` `xlsx`, the `code_execution_20250825` tool, and beta flags for code execution, the Files API and Skills. A skill here is a pre-built package of instructions and helper code maintained by Anthropic. The October 14, 2025 Claude Cookbook tutorial on Skills passes all of these, with `claude-sonnet-4-6` and `max_tokens=4096`, to the Anthropic Python SDK's `client.beta.messages.create()`.

```python
client.beta.messages.create(
    model="claude-sonnet-4-6",
    max_tokens=4096,
    container={"skills": [{"type": "anthropic", "skill_id": "xlsx", "version": "latest"}]},
    tools=[{"type": "code_execution_20250825", "name": "code_execution"}],
    messages=[{"role": "user", "content": "Create an Excel file..."}],
    betas=["code-execution-2025-08-25", "files-api-2025-04-14", "skills-2025-10-02"],
)
```